Ilya is wiring a usage dashboard for a game studio and wonders whether the token numbers he receives are running totals, and which of them might be empty.

In the beta Messages API of the Claude Platform, `BetaMessageDeltaUsage` reports cumulative counts. `input_tokens` (input tokens used), `cache_creation_input_tokens` (input tokens used to create the cache entry) and `cache_read_input_tokens` (input tokens read from the cache) are each a number of at least 0, or null. `output_tokens`, the cumulative number of output tokens used, is a number.

Two further nullable fields add detail. `iterations`, of type `BetaIterationsUsage`, breaks token usage down per sampling iteration. `server_tool_use`, of type `BetaServerToolUsage`, gives the number of server tool requests. Ilya treats the counts as running totals and adds null checks for the three input fields, `iterations` and `server_tool_use`.